Classmethod said of its work with Claude Code that "Parallelization of thinking enables simultaneous progress on multiple projects." According to Anthropic's customer story, the Japanese cloud integrator's engineers came to handle multiple services concurrently, and the company achieved development structures that had previously been impossible with a team of its size.